**Off-by-one question: is Claude's prompt cache lookback 20 blocks before the breakpoint, or 20 including it?**

Including it. Claude prompt caching checks at most 20 positions for each breakpoint (a block marked with `cache_control`), and the breakpoint is position one. With the marker on block 50, the window spans blocks 50 down to 31, and an entry at block 30 is out of reach. When the window holds no matching entry, the checking ends there, unless the request has another explicit breakpoint, in which case it resumes from that one. One counting detail on the Claude API: a run of consecutive `tool_use` blocks takes a single position, and a run of consecutive `tool_result` blocks does as well.